`read:compliance_activities` grants access to the Activity Feed of the Claude Compliance API, `GET /v1/compliance/activities`, which also accepts `read:org_audit`. A 403 `permission_error` on this endpoint has two common origins. Either a Compliance Access Key (`sk-ant-api01-...`) was created without the scope, or a Console Admin API key (`sk-ant-admin01-...`) was created while the organization did not have the Compliance API enabled. Fix it by creating a Compliance Access Key that includes `read:compliance_activities`, or by using a Console Admin API key that carries it.